The Usage and Cost Analytics API docs for Claude Platform link to API reference pages, and those linked pages carry the full parameter and response schemas for usage and cost reports. A separate Anthropic publication covers the practice of cutting spend: the cookbook "Cost optimization on the Claude API", a runnable end-to-end worked example found at `https://platform.claude.com/cookbook/cost-optimization-cost-optimization`. A cost-optimization pass fetches either one when the user needs the full schemas or write-up.